A developer new to writing plan pages notices that the toolkit can draw boxes and arrows, file trees and editable text, and is tempted to use all three in every plan. The html-plan plugin (anthropics/claude-plugins-community), which turns a plan into one HTML page, does include these in its runtime: `doc-flow` for parts and how they connect, `doc-tree` for which files exist, and `doc-draft` for long text the reader should edit.

The skill's blocks reference lists them separately, under "Also in the runtime", and says: "Reach for these only when nothing above fits." The blocks described above them include `doc-mock` for UI mockups, `doc-calls` for call trees, `doc-schema` for data shapes, `doc-code` for code slices and `doc-ask` for decisions. The developer should check those first and turn to `doc-flow`, `doc-tree` or `doc-draft` only when none of them suits.